**Q: My fetch container gets a 404 from `cma-dispatcher` on `/work-item`. Wrong URL? And how is 410 different?**

A: On `GET /work-item`, a 404 from `cma-dispatcher` (anthropics/anthropic-cli) means that nothing is assigned to the calling sandbox pod yet, and the caller should retry. Routes are exact-path and exact-method, so do confirm both. A 410 is final: the pod's work item is closed, and the pod must not expect another.

A successful call returns these fields:

```
{"session_id","work_id","secret","base_url","environment_id"}
```

The `secret` field is the CMA work queue's secret payload passed on verbatim, and that payload embeds the session-scoped token.